# Handoff checklist for a hillclimb dashboard

Suppose a user running the `claude-api` skill's hillclimb workflow, which tests changes to an app in rounds against an eval set, has asked for a dashboard that the report builder's `report.html` does not provide. Go through these checks before telling the user it is ready. They are defaults, to be adapted to the user's data and wishes.

1. **File count and name.** The dashboard is a single self-contained static `.html` file. Its name is its own, such as `dashboard.html`, and never `report.html`.
2. **Location.** It sits in the flow directory, which in the standard layout is `.claude/hillclimb/<flow>/`, and its build script sits next to it.
3. **Refreshing.** Each finished step or round overwrites that same file, so no trail of per-step copies exists. An unfinished round is marked in the form `N/M cases`, and long content starts collapsed.
4. **Origin of figures.** The report builder ran first. All numbers were computed from `results.jsonl`, `_state.json` (split and best), `errors.jsonl` and `vN/change.*`, and the script holds no hand-entered result.
5. **Averaging.** Means are taken per case over the status-ok reps, then over cases. This is the builder's order, and it makes the dashboard match `report.html`.
6. **Network silence.** No script, font or image comes from a CDN or any other network location. Images are inlined as `data:` URIs, and this tag is present so that embedded content cannot load from the network either:

```html
<meta http-equiv="Content-Security-Policy"
      content="default-src 'none'; script-src 'unsafe-inline'; style-src 'unsafe-inline'; img-src data:">
```

7. **Final test.** The file opens from `file://`, and the eval data stays on the machine.